Marcus maintains a Model Context Protocol (MCP) client library and has started adding a flag that remembers whether a call is "asking questions" or "running in the background". He cannot work out when to set it, since nothing tells him in advance which way a call will go.

The MCP Tasks Extension (SEP-2663, created 2026-04-27) makes the flag unnecessary. Multi round-trip requests, which gather input synchronously, and tasks, which run asynchronously, compose through the `resultType` discriminator. Each response is independently typed, and the client switches behavior on the value it receives: `"input_required"` continues the input exchange, and `"task"` signals a task. No state is kept between the two modes.

The client does not know ahead of time that the server will create a task, so Marcus branches on every response. SEP-2663 is Final and historical; the current specification remains the authority.